**A tour of the claude-code-security-review code, from diff to output**

The repository anthropics/claude-code-security-review holds a GitHub Action that reviews pull requests (PRs) for security vulnerabilities with Claude Code. Its README describes the `claudecode/` directory this way:

```
claudecode/
├── github_action_audit.py  # Main audit script for GitHub Actions
├── prompts.py              # Security audit prompt templates
├── findings_filter.py      # False positive filtering logic
├── claude_api_client.py    # Claude API client for false positive filtering
├── json_parser.py          # Robust JSON parsing utilities
├── requirements.txt        # Python dependencies
├── test_*.py               # Test suites
└── evals/                  # Eval tooling to test CC on arbitrary PRs
```

In the last line, "CC" stands for Claude Code.

The action's workflow has five stages: analysis of the diff when a PR is opened; contextual review of what the changes are for and what they may imply for security; generation of findings with detailed explanations, severity ratings and remediation guidance; removal of low-impact or false-positive-prone findings; and posting of review comments on the specific lines of code.

Two files concern the fourth stage. The filtering logic lives in `findings_filter.py`, and `claude_api_client.py` is the Claude API client used for false positive filtering. A user can supply custom filtering instructions through the optional input `false-positive-filtering-instructions`, which is a path to a text file.

The security audit prompt templates are in `prompts.py`. Text from a file named in the optional input `custom-security-scan-instructions` is appended to the audit prompt. Neither of these two inputs has a default.

The action exposes two outputs. The total number of security findings is given in `findings-count`, and `results-file` gives the path to the results JSON file.